**When an AI application has to take an action over MCP**

A user asks an AI application to find a flight, send a message or put an event on a calendar. Fulfilling that request means running logic, such as a database write, a call to an external API or a change to a file. In the Model Context Protocol (MCP), the work is split: the model makes the call in response to what the user asked, and the MCP server executes it. The server feature built for this is the tool.